**Questions and answers: when can two models cost less than one in a Claude app?**

*At what point in a cost search should I try splitting work across models?*
At the very end. In an eval-driven cost-reduction search for a Claude-powered app, multi-model topologies (teams of models) are Step 6, after caching health, the model×effort walk, prompt work and the final confirm run. A task-shape preflight comes first, and for most apps the answer is never. Three documented exceptions justify running that preflight.

*My executor has to be a cheap or non-Claude model. Does that change things?*
Yes, that is the first exception. The executor is the model that carries out the task. When it is constrained in this way, a single plan call by the strong model at the start can pay off, provided the two models have zero interaction mid-run.

*What about a strong model advising a weaker one?*
An advisor is worth examining when the executor is genuinely weak. Advisors pay when the executor sits below the lead model's tier, but there is a floor, so the benefit does not extend to every weak executor.

*Does the kind of output matter?*
It does when the task yields a visible, checkable artifact. Verification transfers between models and capability does not, so such tasks form the third exception.

*If my app fits an exception, should I build the team?*
Fitting an exception earns a preflight and nothing more. The topology still has to beat the model×effort frontier measured in Step 2, meaning the cost and score available from choosing a model and turning the effort setting. A team that only matches what effort tuning already delivers has not cleared the bar.